**Q: We started getting 400 errors from the Claude Messages API right after I added a header for those short status lines shown while Claude thinks. Our org is HIPAA-enabled. I thought thinking was allowed under HIPAA?**

Thinking, Claude's reasoning before an answer, is HIPAA eligible. The feature you added is thinking titles, the short status lines, and those are not eligible. Any request from a HIPAA-enabled organization that sends this beta header returns a 400 error:

```text
thinking-display-titles-2026-12-01
```

Remove that beta header from your requests to clear this error. You can keep using `/v1/messages` with the `thinking` field, since the exclusion is specific to thinking titles.